"Here's what we're selling and what we're on the hook for" is the sales-side framing of a contract summary, while "here's what we're getting and what we agreed to give up" is the purchasing-side one. Which framing applies depends on the playbook used for the review memo, and the top of that memo should state it. Where the memo leaves the side unclear, Claude is to check with the lawyer first. This guidance comes from stakeholder-summary, a commercial-legal plugin skill in Anthropic's claude-for-legal GitHub repository.